A tutoring platform opens each lesson by sending three messages in sequence: the student's level, the topic, then the exercise. The developer wants to bundle them into the opening request but worries they might be stored out of order, or only after the call returns.

Claude Managed Agents settles both points for `initial_events`, the array of events passed when creating a session. Every event is validated and persisted in list order, each with a server-assigned ID, before the create response comes back. The result is exactly what would happen if the events had been posted to the send-events endpoint immediately after creation.

Per-event content rules match that endpoint as well, so the existing `user.message` payloads move into the array with their content unchanged. The developer lists level, topic and exercise in that order, staying within the limit of 50 events.